A backend developer is designing a database table that records each trust rule her team creates for external workloads, and she wants one column per returned value.

The data comes from the 200 response of the Claude API's Create Federation Rule endpoint, `POST /v1/organizations/federation_rules`. A federation rule binds an external OIDC identity to Anthropic, and the returned object has twenty fields:

- Identity: `id`, `type`, `name`, `description`
- Issuer: `issuer_id`, `issuer_name`
- Behavior: `match`, `oauth_scope`, `target`, `token_lifetime_seconds`, `attributes`
- Workspaces: `applies_to_all_workspaces`, `workspace_id`, `workspace_ids`
- History: `created_at`, `created_by_actor_id`, `updated_at`, `updated_by_actor_id`, `archived_at`, `archived_by_actor_id`

Several need care. `attributes` is not yet supported and is always null. `workspace_id` is a legacy single-workspace binding, and `workspace_ids` is preferred. `workspace_ids` is ignored at exchange time when `applies_to_all_workspaces` is true. A rule with `archived_at` set rejects token exchange.